Two oversights can leave idle cleanup deleting `/workspace` files during a Docker Compose rollback of self-hosted Claude Managed Agents. One is an `.env` with no retention line, which keeps the 7-day default in force. The other is a value exported in the terminal, which wins over `.env`. Both involve `CMA_SANDBOX_WORKSPACE_KEEP`. Write `CMA_SANDBOX_WORKSPACE_KEEP=0` into the `.env` of each release, even one without idle cleanup, where it does no harm. Then run `unset CMA_SANDBOX_WORKSPACE_KEEP` ahead of redeploying the old release.